**Q: What happens, step by step, the very first time someone installs my Zoom App from the Marketplace?**

The first install uses Web OAuth, as laid out in the Zoom Apps architecture reference of the partner-built Zoom plugin (Anthropic's knowledge-work-plugins repository). The user clicks "Add" in the Marketplace, and the browser opens Zoom's OAuth page:

```
https://zoom.us/oauth/authorize?client_id=...&code_challenge=...
```

The URL carries the `client_id` and `code_challenge` parameters. Once the user clicks "Allow", Zoom redirects to your app's redirect URI with `?code=...` appended. Your backend then exchanges that code, together with the `code_verifier`, for an access token. From there the backend goes on to request a deeplink that opens the app in the Zoom client.